**Can one claude.ai project sit under two cost codes at once? And what happens in reports when two teams share a code?**

One project takes a single value for each tag key (the reporting category), so its `cost_code` can't be both `CC-4410` and `CC-2075`. It can carry several different tag keys, though, such as `cost_code` alongside `team`.

Sharing a code across teams works well in Claude Enterprise project tags, a beta feature. Picture a Market analysis project with `cost_code` `CC-4410` and `team` `research`, and a Contract review project with `cost_code` `CC-4410` and `team` `legal`. A report grouped by `cost_code` combines them into one `CC-4410` total. A Hiring plans project tagged `CC-2075` lands in a total of its own.